**Domain entries in Claude Tag: which hosts belong**

Domain entries in Claude Tag allowlist a hostname without attaching a credential, so they're meant for hosts the work calls without a key, such as a public API. A host that needs a credential belongs in a connector, which gives Claude its own credential for that service. Hosts covered by a federated connection should be left out of domain entries. An entry can take priority over a federated connection and make Claude's requests go out with no token.